Before returning a borrowed laptop, a freelance web designer named Luca signs out of Claude Code so that the next person starts without his account. The sign-out does not go through cleanly, and he sees:

```
Couldn't finish logging out.
```

Luca needs to complete the job by hand, and the Claude Code message tells him how. First, he deletes or empties the credentials file, following what the message says. Then he checks whether the message includes a link. If it does, he uses that link to revoke his login. The revocation step applies when the message provides a link, while the credentials file step comes first in every case. He should handle both before handing the laptop back.